**Q: Deleting our EFS CloudFormation stack is reversible, yes? Worst case I redeploy the template.**

Don't count on that. For an Amazon S3 bucket set up for Enterprise Frontier Safeguards (EFS, in beta) with CloudFormation, deleting the stack is how you remove Anthropic's access, and deploying the template again doesn't restore it. If you later want a workspace to use that bucket, contact your Anthropic account team before selecting it. The deletion does keep your bucket and its key. The stack's name is in your deploy command: `anthropic-storage-<RoleDigest>`, or `anthropic-storage-<organization ID>` for a setup with fixed role names. Delete it only after the storage destination's delete finishes or your account team tells you to.